To find the id of a particular request sent to the Claude API from C#, make the call in the form that returns the HTTP response. The Claude C# SDK offers that form as `client.WithRawResponse`. On the object that comes back, the request id is exposed directly, under the name `RequestID` with both letters of "ID" in capitals.

```csharp
using var response = await client.WithRawResponse.Messages.Create(new MessageCreateParams
{
    Model = "claude-opus-5-6",
    MaxTokens = 1024,
    Messages = [new UserMessageParam { Content = "Hello" }],
});

Console.WriteLine(response.RequestID);
```